A site reliability engineer named Tom has just installed Anthropic's oncall-kit plugin and worries that one request might switch on automation in a busy channel before anyone has checked it. The kit's `oncall-setup` skill, the instruction file Claude follows for setup, applies when a user has just installed the plugin or asks to "set up on-call", "bootstrap the on-call kit" or "onboard this channel". Tom can type any of those phrases. The skill divides the work into five gated phases, each ending in a stop where a human reviews the output. It tells Claude never to run more than one phase per turn and never to activate anything before Phase 4 sign-off, so under those instructions Tom's first message starts one phase at most.